When a step has to be reliable, a deterministic script such as `validate.py` fits it. When Claude needs to look up a fact, a reference file such as a database schema fits. Guidance that should stay flexible is best written as Markdown, like a form-filling guide. These three strengths correspond to code, resources and instructions respectively, the three types of bundled content in an Agent Skill, which is a directory that Claude reads and runs from a virtual machine's filesystem on Claude Platform.